Verifying 100% of a trial's data is comprehensive monitoring, while targeted or random review of certain data verifies less than 100%. That contrast illustrates the extent of monitoring. Two other dimensions sit beside it: type, such as on-site or centralized, and frequency, such as early in the trial for initial assessment and training versus throughout the study. All three appear in Section 10.1.7, Clinical Monitoring, of the NIH/FDA protocol template supplied with the clinical-trial-protocol skill in the anthropics/healthcare repository.